**Worked example: an automated support handler with the Resend plugin**

Suppose a developer is building an automated support handler that reads customer emails and acts on them. The developer adds the Resend plugin from the Claude plugin marketplace, where its developer tier is shown as Verified. That tier marks plugins from developers whose identity Anthropic has verified. The project then draws on three of the plugin's skills.

**Handling the inbox.** Customer messages trigger actions, which is the condition for using `agent-email-inbox`. Automated support handlers are one of the cases that its description names, next to AI agent inboxes and email-to-task pipelines. The skill also extends to any workflow processing untrusted inbound email.

**Operating the platform.** For work at the terminal, the developer turns to `resend-cli`. This skill manages domains, contacts, broadcasts, templates, webhooks, API keys and logs on the Resend platform, and it sends emails. If the reply to customers is a React Email `.tsx` template, it goes out via this flag:

```
--react-email
```

**Fixing delivery.** Later, some replies land in spam and the bounce rate is high. Both symptoms are listed for `email-best-practices`, which also covers setting up SPF/DKIM/DMARC authentication. The skill's scope is wider than this one problem: it is also for building email features in general, implementing email capture, and ensuring compliance with CAN-SPAM, GDPR and CASL.